# Worked example: clearing, compaction and memory in one Claude API run

A Claude Cookbook demo published on March 20, 2026 ran a Python research agent with three context features active: tool-result clearing (`clear_tool_uses_20250919`), compaction (`compact_20260112`) and the memory tool. It passed the betas `context-management-2025-06-27` and `compact-2026-01-12`. The agent read eight review files in two batches of four.

**Settings.** The clearing trigger was 200,000 input tokens, with `keep` set to 6 tool uses and `exclude_tools` set to `["memory"]`. The compaction trigger was 180,000 input tokens.

**Batch 1.** Four reads brought context to about 167K tokens. Both triggers had been placed above that level, so neither fired and the trajectory tracked the baseline run.

**Batch 2.** Four more reads pushed context to about 330K. Clearing fired first and dropped the earliest reads, which left about 210K. That remainder still exceeded the 180,000-token compaction trigger, and compaction then summarized what clearing had left.

**Memory throughout.** The memory tool stayed active for the whole session, and the task asked for a comparative summary in `/memories` for future sessions. The exclusion kept memory reads and writes from being cleared; without it, an agent could lose track of what it had just stored.

**What the run shows.** Each feature covered its own part of the problem. Clearing and compaction managed the contents of the current window, and memory moved information to external storage that outlives the session, at the price of extra tool calls. This division is why the three can be layered.

**Caution.** The numbers were chosen so that all three features would activate in a single run. They were for demonstration only, and a production configuration depends on the agent's specific context-growth pattern.